`applyFlagSettings(settings)` and `updateSettings(source, settings)` are two `Query` methods in the TypeScript Agent SDK that change settings in different places. `applyFlagSettings()` merges the given settings into the session's flag settings layer at runtime and is available only in streaming input mode. `updateSettings()` writes one allowlisted key to a file, either the project's local settings file or the user settings file, so the value persists for later sessions. It requires TypeScript SDK v0.3.257 or later, which bundles Claude Code v2.1.257.

```typescript
updateSettings(
  source: 'localSettings' | 'userSettings',
  settings: Record<string, unknown>,
): Promise<void>;
```